The connect token is one of the credentials checked when a wrong MCP tunnel domain or ID is corrected in Claude Enterprise. If the install's token is on the correct tunnel's page, no new one has to be stored. If it isn't, ask an Owner (Owner or Primary Owner) for a connect token from that tunnel. An added Docker Compose host waits: its new token is stored at a later step of the correction.